The Claude Code extension for VS Code changed in version 2.1.290 to show message timestamps by default. The setting Claude Code: Show Message Timestamps turns them off. That release also extended the Manage plugins dialog, which now offers a way to review and run a plugin marketplace's install or update command.